The history screen of a screenwriting app shows one row per revision of a character biography, but every row's text box is empty. The biographies are memories in a Claude Managed Agents memory store (public beta, header `agent-memory-2026-07-22`), and the rows come from memory versions, the immutable snapshots recorded at each change.

The blanks follow from a default. `memory_versions.list` returns metadata only, so `content` is absent unless the call passes `view="full"`. The Python fix is one argument:

```python
for v in client.beta.memory_stores.memory_versions.list(
    store.id, memory_id=mem.id, view="full"
):
    print(v.id, v.content)
```

The results are paginated and ordered newest first. The first row is therefore the most recent revision, and a screen that should read from oldest to newest has to reverse the order itself.